**I'm fairly new to the Claude marketplace and came across "What If the Scaler Built This". From the name I assumed it's all about making a plan bigger. Have I got that right?**

Only partly. The plugin's listing describes changing the scale of a plan before committing to it, and one of its four topics goes small. The four are the smallest real test that can fail, the multiple at which the plan breaks, isolated parts rolled out in waves, and a runaway check on automation that acts alone. The breaking multiple concerns growth, while the smallest real test shrinks the plan to its least size. The remaining two deal with staged rollout and unattended automation. This description is the claim of the listing for the plugin, which is by Lex from SigmaStudioz.